An IT manager at a university department must plan the replacement of a Zoom integration that still uses the older, self-signed token method. She wants an ordered task list for her developer, and she wants to know when the old app can be removed.

The partner-built Zoom plugin's authentication guide, in Anthropic's knowledge-work-plugins repository, treats JWT apps as deprecated and gives five steps for moving to Server-to-Server OAuth, the method for backend services without user interaction. First, create a new Server-to-Server OAuth app. Second, request the same scopes, meaning the permissions such as `meeting:read` that the old app held. Third, update the code to use the OAuth token endpoint, `https://zoom.us/oauth/token`. Fourth, test thoroughly. Fifth, delete the JWT app. Deletion is the last step, so the old app stays in place until the new one has been tested.